Every month a creator partnerships lead spends long stretches writing talking points for video creators and podcast hosts, and she wants to know whether AI help has paid off for anyone doing similar work. Anthropic published one figure from its own staff. In its January 26, 2026 article on how its marketers build with Claude, Anthropic reported that its Influencer Marketing team used Claude to write scripts for influencers and podcasts. The company said this freed up 100+ hours per month, which the team could put toward higher-value work. The number is Anthropic's own report for that team, listed alongside results from four other groups in its marketing organization.